**A file or broken symlink in the way of Claude Code's conversation folder**

Claude Code may be unable to save a conversation because a file or a broken symlink blocks the path of the folder it saves to. The repair is to relocate that file or fix that link, using the path Claude Code displays. Whatever the cause, secure a copy with `/export` while the session is still open. The messages that call for these steps are `Can't save conversation to <folder>` and `Can't save this conversation`.